Permissions for every service at a weather-data company are granted through Google Cloud, and its vendor charges arrive through Google Cloud Marketplace. A developer adding a forecast-explanation feature wants Claude to fit that arrangement while using the API that Anthropic itself runs.

Claude Models on Google Cloud (Anthropic managed) matches this. Anthropic launched it on October 22, 2026 as the Claude API operated by Anthropic and reached through the customer's own Google Cloud project. Google Cloud IAM controls access, so the company decides who can call Claude the way it does for its other services. Google Cloud Marketplace handles the billing.

Fast mode, Anthropic's option for faster output, became available there for Claude Opus 5.5 on the same day. The full name matters when choosing: Claude Models on Google Cloud (Google managed) is listed as a separate platform.